**Reply to a sales engineer: a new customer isn't eligible for Enterprise Frontier Safeguards**

*The question:* "We offer Enterprise Frontier Safeguards (EFS) on Claude Platform, and we're about to sign a customer who isn't eligible for it. Can their requests start in our EFS workspace?"

*The reply:*

No. We need a second workspace first. A platform company like ours starts with the workspace that has EFS on. A separate one, with EFS off and Human Review on, is optional only until we serve someone who isn't eligible. It must be in place before we serve this customer.

The two workspaces differ in who looks at safety findings. Human Review means that an Anthropic team reviews what safety monitoring finds, and EFS turns it off. You can see this in the Claude Console: on the Workspaces page, the side panel for our EFS workspace lists **Case review by** as **My organization** or **My organization (approved user profiles only)**. The new workspace keeps Human Review.

Tell me which models the customer plans to call. In the workspace without EFS, any model that requires 30-day data retention needs the **Anthropic managed** card. That card is the Console's choice for storage that Anthropic runs.

A different rule applies to the EFS workspace regardless of who is eligible. Protected health information (PHI) can't be sent there, and that covers PHI we would send on a customer's behalf as well as our own. EFS isn't a HIPAA-eligible service, and a Business Associate Agreement (BAA) with Anthropic doesn't cover it. Where workloads with PHI run is a separate planning question.